**Briefing: Delta Lake coverage in the `sql-queries` skill**

**What it is.** `sql-queries` is a skill in the data plugin of Anthropic's knowledge-work-plugins repository on GitHub. For Databricks SQL it offers a dialect reference in three parts: date/time functions, Delta Lake features and performance tips. Separately, under "Common SQL Patterns", it covers deduplication, funnel analysis, cohort retention, window functions and CTEs for readability.

**Reading past states.** Time travel means querying a table as it stood at a stated point. The skill shows two forms, one keyed to a timestamp and one to a version number, along with a command that shows the table's history:

```sql
SELECT * FROM my_table TIMESTAMP AS OF '2024-01-15'
SELECT * FROM my_table VERSION AS OF 42

DESCRIBE HISTORY my_table
```

**Writing changes.** The skill labels its `MERGE` statement an upsert. Rows of `source` whose `id` matches a row in `target` trigger an update, and rows with no match are inserted:

```sql
MERGE INTO target USING source
ON target.id = source.id
WHEN MATCHED THEN UPDATE SET *
WHEN NOT MATCHED THEN INSERT *
```

**Tuning.** Four performance tips close the Databricks reference, and each has its own occasion:

- For query performance, the skill points to Delta Lake's `OPTIMIZE` and `ZORDER`.
- Compute-intensive queries are where it recommends leveraging the Photon engine.
- Datasets that are accessed frequently are candidates for `CACHE TABLE`.
- Partitioning should be by low-cardinality date columns, that is, date columns with few distinct values.